An auction house wants its lot-description agent on a Claude model that came out after the team installed its agent server. The developer assumes she must first schedule a server upgrade.

A self-hosted Claude Managed Agents server can use a model that is newer than its own release. The work depends on `inference.provider`, the setting that selects where model calls are sent:

- **`anthropic` (the Claude API) or `bedrock` (Amazon Bedrock):** usually nothing, since the server finds the model in the provider's model list.
- **`vertex` (Claude Models on Google Cloud (Google managed)) or `foundry` (Microsoft Foundry):** add the model to `model_id_overrides`.
- **`gateway` (a model gateway that you run):** add the model to `model_map`.

Whenever she changes a setting, she restarts the servers. She should also expect `system.message` events to be off by default for the newer model, whichever provider she uses.